# FAQ: testing MCP authorization on localhost

These answers concern a Model Context Protocol (MCP) server protected with OAuth and served over HTTP at `http://localhost:3000/mcp`.

**Can I check anything before I have a token?**
Yes, discovery works without one. Running `curl -i -X POST http://localhost:3000/mcp` should give a `401` that carries a `WWW-Authenticate` header. Running `curl http://localhost:3000/.well-known/oauth-protected-resource/mcp` should return the Protected Resource Metadata (PRM) document, which holds the server's URL and the issuer.

**Is the MCP Inspector the only way to try the login flow?**
No. A client such as Visual Studio Code can connect too. From its Command Palette, run **MCP: Add Server**, choose HTTP as the type, and enter `http://localhost:3000/mcp`.

**My client ID is a URL. Why does the authorization server reject it?**
The authorization server has to fetch the `client_id` URL from its own network, so start by checking that it can. Then see whether it keeps a list of trusted client domains. If it does, the host of that URL must be on the list.

**Login worked, but the Inspector reports `auth_required`. Was it a `401` or a `403`?**
The message can't tell you, because the Inspector prints the same text for both. It only means that your MCP server refused the token it just received. Present the token directly and read the status line:

```bash
curl -i -X POST http://localhost:3000/mcp -H "Content-Type: application/json" -H "Authorization: Bearer <token>"
```